A PHP developer who wants to call Claude through Anthropic's official SDK adds it to the project with Composer. Two packages go in together, the SDK and Guzzle, so the install line lists both names. The SDK's package name is `anthropic-ai/sdk` and the second package is `guzzlehttp/guzzle`:

```bash
composer require "anthropic-ai/sdk" "guzzlehttp/guzzle"
```